A platform engineer at a logistics firm needs to change one label on a project that already has several others, set by colleagues in different departments. His worry is that sending only his change will wipe out everyone else's.

With the Claude API's beta Update Project Tags endpoint, it will not. The endpoint sets or removes a project's tags, which have keys and values, and it merges the changes into the tags the project already has. Values for keys that the request does not name are kept.

```
POST /v1/organizations/apps/projects/{claude_project_id}/tags
```

He fills in `{claude_project_id}` with the project's ID and names only the key he wants to set or remove. He has no need to resend his colleagues' tags in order to preserve them. Leaving a key out of the request does not remove that tag, since unnamed keys keep their values.